A newsroom fact-checking tool splits an article among helper agents and counts them down as they finish. The counter waits for a "terminated" signal from each helper, and it never reaches zero even though the checks are complete.

In multiagent sessions on Claude Managed Agents (beta), a subagent that finishes its work goes `idle`, not `terminated`. Finishing therefore does not trigger the `session.thread_terminated` webhook. The event tied to a waiting agent is `session.thread_idled`, which fires when an agent in a multiagent interaction is waiting for input, so the tool should watch that one.

Two kinds of thread behave differently. An advisor thread terminates once its consultation completes. The threads of a workflow run terminate when the server archives them, by the end of the run. For those, `session.thread_terminated` is expected in normal operation.